**"Prompt is too long" with no mention of compaction**

*Claude Desktop on third-party (3P) shows plain `Prompt is too long`. There's no `automatic compaction failed` text. Same troubleshooting as the context-window card?*

No, start somewhere else. The `Your context window is full` card covers the case where a session tried to compact, or summarize the conversation to shorten it, and the summary request failed. When `Prompt is too long` appears without `automatic compaction failed`, first check that your LLM gateway meets two sets of requirements: those for usage fields and those for error forwarding. Do the same when the session displays your gateway's own request-too-large error. If both check out, the `Prompt is too long` entry in the Claude Code error reference covers the other causes.